**Q: Our plugin marketplace is a private repo. If I register it in Claude Code's managed settings, does everyone get access automatically? Some of our staff don't even have accounts on the git host.**

Registering the marketplace grants no access. When a Claude Code marketplace is a private git repository, each user needs read access to it. The clone runs with git on the user's own machine, using the credentials stored there, and it shows no prompts, so nobody gets a chance to type a password during the clone.

Give read access to the users who have git-host accounts and make sure their credentials are stored on their machines. For the staff without git-host accounts, use a seed instead of the git clone.